Since last week's latency tuning, a ski-resort concierge bot shows guests an error whenever Claude declines a question and the backup model should take over. Ordinary answers still work. The tuning added this setting to every request:

```
speed: "fast"
```

That setting turns on fast mode, and it is a common cause of a 400 error under client-side fallback, the beta SDK middleware that retries a refused request on models the developer lists. A retry carries the original settings, so `speed: "fast"` travels to a fallback model that might not accept it.

The developer should first read which field the 400 error names. The rule for a rejected field is to give it another value on the fallback entry, or `null` to remove it. For a streaming bot this remains workable in TypeScript, C#, Java and Ruby, because `speed` and `model` are the two entry settings those SDKs apply in a stream.